People who try a Claude feature in research preview or beta can have some influence on it, because Anthropic uses their feedback to help inform the decisions it makes about these still-evolving features. If you have something to report about how one of them works for you, share it with Anthropic's Support team.